**My marketplace folder is written and validated. How do I make Claude Code aware of it, and where does it remember that?**

Register the directory from your shell:

```bash
claude plugin marketplace add ./my-marketplace
```

Here `./my-marketplace` is the local directory that contains `.claude-plugin/marketplace.json`, the catalog of your plugins. Run in a terminal, the command responds with:

```
✔ Added marketplace: my-marketplace (declared in user settings)
```

The phrase "declared in user settings" answers your second question: Claude Code has recorded the marketplace in your user settings file. Registering and installing are separate steps, so next run `claude plugin install` for the plugin you want, such as `my-first-plugin@my-marketplace`.